`CLAUDE_AUTO_BACKGROUND_TASKS` must be `1` for a non-interactive Claude Code session outside the cloud to get MCP tasks, which are long jobs that a Model Context Protocol server runs itself. The session must be an Agent SDK session or a `claude -p` run reading `--input-format stream-json`. Two other variables must not block the feature: `CLAUDE_CODE_DISABLE_MCP_TASK_BACKGROUND` can't be `1`, and `CLAUDE_CODE_MCP_AUTO_BACKGROUND_MS` can't be `0`. Keep the session's input open until the task ends, so that you get its result.

```bash
CLAUDE_AUTO_BACKGROUND_TASKS=1 claude -p --input-format stream-json
```